A financial advisor depends on custodians, portfolio platforms, planning tools and customer relationship management (CRM) systems. Anthropic now allows Claude to be connected to all four kinds of tool, and it pairs those connections with skills tailored to an advisor's daily work. The offering is called Claude for Financial Advisors.